**I assumed Claude Haiku 5.5 was the no-thinking model and that Opus 5.6 runs at high effort out of the box. Correct?**

Neither assumption holds. Claude Haiku 5.5 does have adaptive thinking, the mode in which the model decides how much to think, steered by the effort parameter. The difference is that Claude Haiku 5.5's thinking is listed as "Adaptive," while Claude Opus 5.6 and Claude Sonnet 5.6 are listed as "Adaptive (always on)."

On effort, Claude Opus 5.6 defaults to `medium` on the Claude API, as do Claude Sonnet 5.6 and Claude Haiku 5.5. You may be thinking of Claude Fable 5.2, which defaults to `high` and, like Opus 5.6 and Sonnet 5.6, has adaptive thinking always on.